A pager goes off at a podcast transcription service. Minutes after a developer attached the company's AWS KMS key to a Claude Platform workspace, an alert reports four access-denied errors in CloudTrail. The on-call engineer wonders whether the key policy is wrong and considers rolling back.

With customer-managed encryption keys (CMEK), these entries are normal. On Claude Platform and Claude Enterprise, every check that Anthropic runs on the key adds four access-denied errors to CloudTrail, and they are expected. Attaching the key to a workspace triggers a check, as do verifying the key and viewing it on claude.ai.

To confirm that the entries are the expected ones, the engineer matches three fields: `requestParameters.encryptionContext.associatedData` is `Y21lay12YWxpZGF0aW9u`, `userIdentity.accountId` is `915198916910`, and `resources.ARN` is the key's ARN.